**An `override` that lowers `seats` on low risk**

This `.claude/approvals.yml` shows a Claude Approvals `override` driven by a custom classifier named `repo/change_risk`:

```yaml
# .claude/approvals.yml
version: 1
rules:
  - purpose: "Two people. One is enough when the risk is low."
    paths: ["**"]
    verdict: { claude: comments, seats: 2 }
    override:
      - { if: "repo/change_risk = low", verdict: { claude: comments, seats: 1 } }
```

The rule's own verdict, `seats: 2`, requires two people. The entry in the `override` list requires one when the classifier answers `low`. If a run gives no answer, the two-person verdict applies. Claude Approvals is in public beta for organizations on Team and Enterprise plans.